**Can a repo's `.claude/settings.json` use `allowRead` to open up a credential folder that Claude Code's sandbox normally hides?**

No. `sandbox.filesystem.allowRead`, which re-opens reading for sandboxed commands inside blocked or hidden areas, is accepted in every Claude Code settings file: user, project, local and managed. Project settings (`.claude/settings.json`) and local settings (`.claude/settings.local.json`) come with limits, however. In those two files, Claude Code ignores an entry that points at a credential location hidden by default, and it equally ignores an entry for any path inside such a location. If you added one there and your sandboxed command still can't read the file, this rule is the likely cause.